**Q: I run the Anthropic Terraform provider on Claude Platform on AWS. Am I right that a plan can hide changes to a telemetry destination's workspace list?**

You are right, in one specific situation. On Claude Platform on AWS, Terraform sees only the workspaces of your own account and Region on the list of an `anthropic_beta_telemetry_destination`, the resource that defines an OpenTelemetry destination. Workspaces from other accounts or Regions can be on the list without Terraform seeing them.

Two kinds of apply can remove those other workspaces from the list: one that replaces the destination, and one that switches the `workspaces` argument between `all`, `include` and `exclude`. The plan does not show that removal, so a clean-looking plan for either kind of apply says nothing about the workspaces outside your account and Region.